Internal codenames, go-links, internal hostnames, Slack links, internal document links, customer data and internal metrics are all barred from one Anthropic repository that describes itself as destined to be public. A companion rule covers models: one may be mentioned only if it is publicly available, and its public name is the one to use. Both rules come from the `CLAUDE.md` file of anthropics/claude-code-playground, the Anthropic DevRel team's playground for Claude Code on GitHub.